Regenerating `report.html` is the step that follows the last rewrite of `narrative.md` when `/claude-api hillclimb` wraps up its work on a Claude-powered app. The builder is either the full one or the lite one, just as in the rounds of the loop. Once regenerated, `report.html` is the artifact the user is pointed to for per-case detail, meaning the results on individual eval cases.